**Q: I'm fairly new to this. I watch the main session stream, and I think one of my subagents had a tool call refused, but no event for it ever showed up. Where did it go?**

Look at that subagent's own thread stream. In a Claude Managed Agents multiagent session (beta), requests that need your client, such as a tool call paused for approval or a custom tool call, are cross-posted to the primary thread. A call that the server denies under the `auto` permission policy is handled differently: it is not cross-posted. Both the call's event and its error tool result appear only on the stream of the subagent's thread. The denial doesn't stop the subagent, which keeps running.